**The iOS Reference Map in the Zoom plugin**

The Zoom plugin is a partner-built Claude plugin kept in the anthropics/knowledge-work-plugins GitHub repository. Its README describes it as a tool for planning, building and debugging Zoom integrations, one that routes into the right Zoom references without making the user read the whole doc tree first. One of those references is the iOS Reference Map for the Zoom Meeting SDK, stored at `partner-built/zoom-plugin/skills/meeting-sdk/ios/references/ios-reference-map.md`.

The map begins by naming two bodies of Zoom material. The iOS docs are at https://developers.zoom.us/docs/meeting-sdk/ios/, and the API reference is at https://marketplacefront.zoom.us/sdk/meeting/ios/annotated.html. The two addresses are on different hosts, `developers.zoom.us` and `marketplacefront.zoom.us`.

Next comes a crawl coverage snapshot, which is a count of the pages captured from each body of material. It records 55 docs pages and 643 API reference pages. The captured API reference is therefore more than eleven times the size of the captured docs by page count.

For the larger body, the map singles out seven key entry pages, meaning places to start in the API reference:

- `annotated.md`
- `classes.md`
- `files.md`
- `hierarchy.md`
- `functions*`
- `globals*`
- `pages.md`

Five of these are written as full file names ending in `.md`. The other two, `functions*` and `globals*`, end in an asterisk and carry no extension. The first entry, `annotated.md`, has the same base name as `annotated.html`, the page that the API reference address points to.